# Worked example: reading a changed Claude API bill

A developer on a Claude Team plan runs two workloads: a support assistant on Claude Sonnet 5.5 that relies on prompt caching, and a ticket classifier moving from Claude Haiku 4.5 to Claude Haiku 5.5. Several changes dated October 7, 2026 affect the numbers.

**Step 1: reprice the cache reads.** Anthropic lowered prompt cache reads on Claude Sonnet 5.5 from $0.20 to $0.10 USD per million tokens, which is 0.05x the base input price instead of 0.1x. Suppose the assistant reads 300 million cached tokens a month:

- Before: 300 × $0.20 = $60
- After: 300 × $0.10 = $30

Cache writes and all other prices stayed the same, so only this line shrinks. The $0.10 rate belongs to Claude Sonnet 5.5. Cache read prices differ by model, and the developer cannot reuse it for the classifier.

**Step 2: remeasure the classifier.** Claude Haiku 5.5 uses a tokenizer that produces more tokens for the same text. Identical tickets will count as more tokens than before, so the developer measures them again on `claude-haiku-5-5`.

**Step 3: check the response shape.** Adaptive thinking is on by default for Claude Haiku 5.5. A classifier response can begin with `thinking` blocks ahead of the label, and their text is left out unless `thinking.display` is `"summarized"`. The developer updates the parser to look past those blocks.

**Step 4: claim the plan's credits.** Claude Max, Ultra, and Team plans started including monthly API credits that day, so this Team plan developer has credits to claim.